Five choices shape a newly scaffolded Claude Agent SDK project. Tooling can be npm/yarn/pnpm or pip/poetry. The starting point can be minimal, basic or a specific example. The agent can be of the coding, business or custom type. The language is either Python or TypeScript, and the project needs a name, which is requested when it was not given already. The command that gathers these answers interactively is `/new-sdk-app`, from the Agent SDK Development Plugin.